A student building a flashcard maker in Python has a key from the Amazon Bedrock console and has begun writing a wrapper that attaches it to each outgoing call by hand.

The wrapper is unnecessary. When the SDK calls Claude in Amazon Bedrock (`bedrock-mantle`), a bearer token, known in AWS as an Amazon Bedrock API key, is supplied through the `AWS_BEARER_TOKEN_BEDROCK` environment variable. With the Python SDK, the setup is:

```bash
pip install -U "anthropic[bedrock]"
export AWS_BEARER_TOKEN_BEDROCK="<token>"
```

Placing the token in the `x-api-key` or `Authorization` header is the method for direct HTTP requests. The IAM identity behind the token needs `bedrock-mantle:CallWithBearerToken` and `bedrock-mantle:CreateInference`. Bearer tokens are the least preferred of the three authentication paths, since AWS recommends signing with temporary AWS credentials whenever possible.